Sending an identical prompt from a development workspace and then from a production workspace on the Claude API doesn't let the second request use the first one's cache, even though both workspaces sit in one organization. The reason is workspace isolation of prompt caches: each workspace has its own. Besides the Claude API, some cloud platforms separate prompt caches by workspace in this way, and on those platforms the example plays out the same.